Threshold compaction, the Claude Platform beta feature that automatically summarizes older context at a token threshold, is eligible for zero data retention (ZDR). Restrictions apply to Covered Models. The results of this server-side compaction are returned in the API response and round-tripped statelessly: the client receives the summary in a `compaction` block and sends it back in the messages of its next request.